Community legal skills can bundle regulations, statutes or procedural templates, and the user needs a point at which to check that such material is still current. To set that point, Claude is instructed to ask how long bundled reference material should be trusted before a reminder to verify it. This question comes once the allowlist and deployment context are settled, ahead of the five questions that build the practice profile. The instruction belongs to the cold-start-interview skill of the Legal Builder Hub plugin in the anthropics/claude-for-legal GitHub repository.